The credentials stage, titled **Get credentials for the correct tunnel**, can be bypassed while fixing a wrong value on a Claude Enterprise MCP tunnel install if three conditions all hold. The install's connect token is on the correct tunnel's page. Its certificate authority (CA) fingerprint is there and not revoked. The setup component has never passed with another tunnel's setup token. Research preview tunnels can use this correction only on release 3.0.0 or later.